An education researcher is compiling a list of real school systems where the effect of AI tools on teachers is being studied. He wants to know whether Anthropic has committed to any such work, where, and what it measures.

On August 28, 2026, Anthropic said it would pilot an evaluation of Claude for Teachers that fall in the Detroit Public Schools Community District. The stated subject is the impact on educator wellbeing and practice, and Anthropic said it would work closely with teachers to study it. Two details matter for his list. The work was described as a pilot, and it was announced as taking place in fall 2026. Anthropic presented it as part of its broader education efforts to support teachers and improve learning outcomes for students.